An error and an expiry call for different handling in the results of a Claude Message Batches API batch. An expired request needs to be submitted again. An errored one comes with an error to read, found two `error()` calls deep. With the Anthropic Java SDK, where `response` is a `MessageBatchIndividualResponse`:

```java
response.result().expired().ifPresent(expired ->
    System.out.println("Resubmit " + response.customId()));
response.result().errored().ifPresent(failed ->
    System.out.println(failed.error().error()));
```

The accessors to remember are `expired()` for the first case and `errored()`, with `failed.error().error()`, for the second.